# Worked example: opening a tab and loading a page with the Claude Messages API browser toolset

This example follows three calls in the browser toolset of the Claude Messages API: opening a tab, loading a site in it and stepping back in history.

**Step 1: open the tab.** The `new_tab` tool, with input type `BrowserNewTabInput` and block type `BrowserNewTabToolUseBlock`, opens a new empty tab and returns its tab_id.

**Step 2: load a page.** The `navigate` call is a `BrowserNavigateToolUseBlock`. The block below uses an illustrative `id` and a placeholder tab value, and it leaves out the `caller` field, which is also part of the block.

```json
{
  "type": "tool_use",
  "id": "example_call-2",
  "input": {
    "url": "example.com",
    "tab_id": "<tab_id returned by new_tab>"
  },
  "name": "navigate",
  "toolset_name": "browser"
}
```

The address carries no protocol, so it defaults to https://. Around the input are the fields that the browser tool use blocks share: `type` is `"tool_use"` (the default), `id` matches `^[a-zA-Z0-9_-]+$`, `name` is fixed for the tool, and `toolset_name` is `"browser"`. The `new_tab` block of step 1 has the same layout, with `name: "new_tab"` and its own input type.

**Step 3: go back.** History navigation uses the same `url` field, which accepts "back", "forward" or "reload" in place of an address. The `BrowserNavigateInput` for this call is:

```json
{
  "url": "back"
}
```

No `tab_id` appears here. That field is an optional string or null naming the tab to act on, and omitting it selects the active tab. `BrowserReadConsoleInput`, the input of the `read_console` tool, accepts `tab_id` under the same rule.